Claude's Messages API and Managed Agents differ in how many routes they offer for `search_result` blocks, the content type that carries your text with a source and title. The Messages API has two: a block can go in a tool result, or it can be placed directly in a user message. Managed Agents has one, the tool result. A `user.custom_tool_result` event can hold the blocks there, but a `user.message` event cannot.